**Five mistaken beliefs about Claude message batches, corrected**

The Message Batches API (`POST /v1/messages/batches`) accepts Messages API requests in bulk and processes them asynchronously. The corrections below use Go SDK names where code is involved.

**"Half price means waiting days."** Batched requests cost 50% of standard prices, and the wait is bounded: most batches are complete within 1 hour, and 24 hours is the maximum.

**"The results clock starts when the batch finishes."** Results stay available for 29 days measured from the batch's creation. A batch that takes a full day to process leaves about 28 days to collect its output.

**"Only the number of requests limits a batch."** Two caps exist, 100,000 requests and 256 MB. A batch of large requests can reach the size cap with far fewer than 100,000 entries.

**"An asynchronous API must support async tools."** It does not. A batch request cannot use the wait tool, and it cannot place a `status` on a `tool_result`.

**"Any failed request can simply be sent again."** That holds for an `anthropic.MessageBatchExpiredResult`, which should be resubmitted. For an `anthropic.MessageBatchErroredResult` held in `r`, read `r.Error.Error.Type` first: `"invalid_request_error"` calls for fixing the request before resubmission, and `r.Error.Error.Message` contains the error's message.

A related Go slip is dropping a params struct that has nothing in it. The argument is still required after the batch ID:

```go
batch, err = client.Messages.Batches.Get(ctx, batch.ID, anthropic.MessageBatchGetParams{})
stream := client.Messages.Batches.ResultsStreaming(ctx, batch.ID, anthropic.MessageBatchResultsParams{})
```